Classifier refusals are declines issued by safety classifiers, which can stop a request on some Claude models. The condition matters: this applies to some models and not to every one. The form matters too, because on Claude Platform the decline is delivered as a normal response and not as an error, so a refused request looks like a completed call to error-handling code.